**Trimming history can break an effort change's neighbors**

Code that tidies a Claude conversation might drop an empty `system` message as clutter, or shift it to another index. If that message carries `output_config.effort`, the cleanup has a cost on models with preserved thinking: thinking blocks located after it become invalid. Inserting one ahead of content that was already sent has the same result. Append the message at the end of what's been sent and resend it unmoved. This is the placement guidance for per-message effort (beta), and the API's treatment of invalidated blocks depends on `prefix_mismatch_behavior`.